**Five cleanup mistakes after stopping an MCP tunnel install**

Once a departing install of a Claude Enterprise MCP tunnel is stopped, three steps remain: revoke its tokens, revoke its certificate authority (CA) if unused, and delete its credentials.

**Revoking a shared connect token.** An Owner looks up tokens by name on the tunnel's page and revokes the install's own connect token and any setup token it got. A connect token that another install also uses must stay until the last step is done; you then replace it on that other install.

**Handing the Owner every fingerprint.** Revoking a CA makes requests fail immediately wherever it is still used, until an Owner adds it again or you replace it. Hold back CAs recorded for remaining installs or added hosts, and any new CA that one of them has yet to move to. The rest are revoked under **Certificates**.

**Running the Helm delete command unedited.** It names two Secrets, but there can be more:

| Secret | Contents |
| --- | --- |
| `mcp-tunnel` | CA and server certificate from setup |
| `tunnel-connect` | Connect token |
| `tunnel-setup` | Setup token |
| `tunnel-ca` | Your own CA |
| `tunnel-tls` | Your own server certificate |

Names change when a connect token or your own CA is replaced, so list them with `kubectl -n mcp-tunnel get secrets` and name each in `kubectl -n mcp-tunnel delete secret`.

**Skipping the final look.** `kubectl -n mcp-tunnel get pods,secrets` should show nothing from the install, except renewal pods that stay on Argo CD. Clear a failed setup Job like this:

```bash
kubectl delete job,sa,role,rolebinding,netpol -n mcp-tunnel \
  --field-selector metadata.name=mcp-tunnel-setup
```

On Argo CD, a lingering object needs its `argocd.argoproj.io/hook-finalizer` finalizer removed.

**Deleting `data/` by relative path.** On Docker Compose, use `sudo rm -r /path/to/mcp-tunnel/data` on the departing install only, after confirming that a moved CA reached the new first host. Deletion keeps a new install from reusing the CA. Backups go when no install uses it.